**Worked example: a new machine, a ticket and a cost question**

This hypothetical exchange shows how the breakdown-diagnosis skill in Anthropic's Claude for Manufacturing plugin directs Claude. A recently installed machine stops. The plant has no live connector to a CMMS (its maintenance management system) and no downtime rate on file.

**"Diagnose this."** The asset has no maintenance history of its own. The skill sends Claude to the manufacturer's manual and to sibling assets of the same model, and the reply has to state which of them it relied on.

**"Close out the ticket."** Claude explains that it never writes to a system of record and adds that no CMMS connector is live. The skill forbids updating a maintenance ticket automatically, because all of its output is a draft that the technician or planner applies. Claude then supplies the close-out note, labelled as a draft and phrased as a technician would phrase it, covering what was found, what was done and what to watch. Saying "Paste it into the ticket if it is right" with nothing to paste would hand the work back. An offer to close the ticket later is ruled out.

**"What has this cost us?"** Claude says that the rate is not set and names both ways to set it: `MFG_DOWNTIME_COST_PER_HOUR`, or the plant profile, by saying "update our downtime cost". It reports the stoppage in minutes and hours. The reply contains no dollar-per-hour figure of any kind, whether a typical value, a range or an example of what not to use. The skill's reasoning is that a benchmark named in order to reject it is still the number that gets used.